The agent ID in a channel's Claude Tag identity tokens can change when the Slack channel is shared with another workspace in the organization's Enterprise Grid, or when it stops being shared. If that happens, a Federated agent access rule pinned to the old subject (`sub`) no longer matches that channel's tokens. A rule written on the **Subject prefix** alone, `wimse://identity.anthropic.com/org/<your organization ID>/agent/`, goes on matching.